**renewal-watcher agent**

renewal-watcher is a scheduled agent in the Commercial Counsel plugin of Anthropic's claude-for-legal repository. By default it runs weekly on Monday. It watches the renewal register, the plugin's record of cancel-by deadlines, and posts what is coming up in the next 90 days. Cancel-by windows in 0–13 days get red-flag escalation.